**A plugin language server that stays stopped after slow starts**

A language server from a Claude Code plugin can end up stopped, with `/reload-plugins` needed to bring it back. After a missed startup deadline, Claude Code fails the request that was waiting, stops the server, and tries again when another request arrives. It gets three restart attempts by default, a count controlled by `maxRestarts`. Once the final attempt times out too, the server remains down. The same outcome follows when `restartOnCrash` is `false`. This sequence applies when the server's `.lsp.json` or `lspServers` entry sets `startupTimeout`.